Registering an issuer, creating a service account and creating a federation rule for an Okta workload can happen in two ways under Claude API Workload Identity Federation, and the values are identical in both. They can be sent to the Admin API, or entered in a Claude Console wizard that creates the resources. The wizard starts at `platform.claude.com/keys/workload-identity`, the Workload identity page, with a click on **Connect workload** and the choice of **Custom OIDC**.